**What does a failed Claude API response body look like? Asking before I define a struct for it.**

The API always returns errors as JSON. A top-level `error` object always holds a `type` and a `message`, and the response includes a `request_id` field for tracking and debugging:

```json
{
  "type": "error",
  "error": {
    "type": "not_found_error",
    "message": "The requested resource could not be found."
  },
  "request_id": "req_011CSHoEeqs5C35K2UUqR7Fy"
}
```

Leave your struct room to grow. Under the API versioning policy, the values within these objects can expand, and new `type` values can appear. Your parser should therefore accept an `error.type` it hasn't seen before. Note also that `request_id` sits beside the `error` object, not inside it.